**Only our own servers call Claude. Are per-customer tokens still required?**

*Small team here. Every billable Claude call for our linked customers leaves from one back end that we wrote and operate. I assumed Linked billing forces us to store and refresh a token per customer.*

It doesn't. In Linked billing, part of the Claude Platform OAuth beta, a customer's OAuth access token is a credential that can bill only that customer, and its purpose is to contain code you don't fully control, such as an agent's sandbox. When all requests that bill a customer originate in your own back end, you can skip those credentials and bill customers as your operator service account. As with the rest of the beta, this behavior can change.